**SCIM and JIT provisioning in Claude Enterprise domain claiming**

SCIM and JIT are the two provisioning options that satisfy the provisioning prerequisite for Claude Enterprise domain claiming, which migrates personal Claude accounts on a verified domain into the Enterprise workspace. When SCIM is enabled, provisioned accounts are linked to migrated accounts by matching email addresses. The two methods should not be enabled simultaneously. If both are active anyway, SCIM takes precedence over JIT provisioning.